**Keeping auto mode's server-side review working through a gateway**

For Claude Code's auto mode to receive its classifier review from the server, an LLM gateway has duties in both directions. On the way back, it returns responses and streaming events exactly as received, with tool-use IDs and the `safeguard_results` field, which holds the review, left intact. On the way out, it forwards the review's beta header and body field without changes, adding the value to its list if it permits `anthropic-beta` values by name. That value is currently `dangerous-tool-use-2026-09-03`, and its partner body field is `safeguards`.